**I've used the Civitatis plugin to find a few tours I like for a trip lasting several days. Can it arrange a schedule, and do I have to accept whatever it picks?**

It can arrange one, and you are not limited to its picks. For a multi-day trip, ask the Civitatis plugin in Claude for a day-by-day itinerary. There are two ways to get it. Civitatis can build the itinerary automatically, drawing on the destination's top activities, or it can let you customize the plan with specific tours you have already found. Since you have some favorites in hand, the second route fits your case. The plugin's tool list includes one named `suggest-itinerary`.